To find the Reference Listed Drug (RLD) behind a generic, Claude is pointed to the FDA's Orange Book. For biologics and biosimilars the place to look is the Purple Book, for drug codes it is the NDC Directory, and for approved drugs along with labels and reviews it is Drugs@FDA. This assignment of research needs to FDA databases comes from the clinical-trial-protocol skill, a Claude Code skill for drafting preliminary trial protocols that Anthropic keeps in its anthropics/healthcare repository.